# Retention and message identity in local session transcripts

The Claude Compliance API applies retention to a local session's transcript at the moment of reading. Its local session messages endpoint, `GET /v1/compliance/apps/sessions/local/{local_session_id}/messages`, never returns a turn that lies at or before the child organization's retention boundary. If a session began before the boundary and continued after it, the transcript opens with one placeholder in place of all the earlier turns, marked `content_unavailable` with `reason: "retention_elapsed"`.

That marking lives in `provenance`, the field that says where a turn's content came from. Most messages have a null `provenance`, which means verified content: on an assistant message, content Claude produced during the session, and on a user message, content the client sent in a user turn, which a person did not necessarily write. A non-null value has a `type` of `content_unavailable`, `client_asserted` or `synthetic_marker`, and callers should tolerate types they do not recognize. For `content_unavailable`, the `content` array is empty and `reason` explains why.

The `model` field depends on the same distinction. On an assistant turn it names the serving model, as the underlying Messages API response reported it. It is null on user messages and on any assistant message that has `provenance` set; when content is unavailable, the serving model is not known.

Identifiers hold steady while the boundary advances. Every message `id` begins with `clsm_` and stays the same for as long as its turn is retained, regardless of older turns aging out. The `retention_elapsed` placeholder has an identifier distinct from that of every retained turn, and it changes only when further turns age out. Two reads of one session can therefore show matching IDs for the surviving turns and a different ID for the placeholder.